Some keys used with the Claude API's Plugins API have no organization of their own. Such a key has to say which organization it is reading on every call that fetches a Plugin by ID, using that organization's UUID or the ID that starts with `org_`. The place for this value is the `organization_id` query parameter of Get Plugin, which serves Claude Enterprise organizations only:

```
GET /v1/organizations/plugins/{plugin_id}?organization_id=<UUID or org_-prefixed ID>
```